`ANTHROPIC_PROFILE=other-ws` placed before a command, or `--profile other-ws` placed inside it, runs that one Claude Platform `ant` CLI command under a different stored sign-in:

```bash
ant --profile other-ws models list
ANTHROPIC_PROFILE=other-ws ant models list
```

Neither line changes the active profile. They diverge once `ANTHROPIC_API_KEY` or `ANTHROPIC_AUTH_TOKEN` is set. Either variable takes precedence over `ANTHROPIC_PROFILE`. With the latest version of `ant`, API requests made with `--profile` ignore both variables, unless a key or token is piped to the command.